Berth assignments at a marina come from two kinds of job. The morning job needs a spreadsheet of arriving boats, and the evening job needs logged-in access to the harbour's own tool server. The developer assumed that each would need its own way of starting a run.

With Managed Agents on Claude Platform, both jobs are sessions, meaning runs of an existing agent, created by `client.beta.sessions.create` in the TypeScript SDK's beta namespace. The optional attachment is what differs. `resources` mounts uploaded files, and `vault_ids` attaches vaults, which hold credentials for MCP servers. Both calls also pass `agent`, `environment_id` and `async_tools`.

```typescript
const morning = await client.beta.sessions.create({
  agent: { type: "agent", id: agent.id, version: agent.version },
  environment_id: environment.id,
  async_tools: { type: "enabled" },
  resources: [{ type: "file", file_id: file.id, mount_path: "/data.csv" }],
});

const evening = await client.beta.sessions.create({
  agent: agent.id,
  environment_id: environment.id,
  async_tools: { type: "enabled" },
  vault_ids: [vault.id],
});
```

The `agent`, `environment`, `file` and `vault` objects all exist before these calls.